# Getting from a Claude conversation into an artifact's content by keyboard

Reaching the content of a Claude artifact with only a keyboard involves three places in order: the conversation, the header of the artifact panel, and the artifact below that header.

1. In the conversation, tab to the artifact.
2. Open it with Return, or Enter on Windows. Focus (where the next key press lands) shifts to the panel that appears beside the conversation.
3. Tab across the header buttons.
4. Continue with Tab to arrive inside the artifact.

To return to the header buttons from inside the artifact, the key is Shift+Tab.